**Q: I'm polling an MCP task. How do I tell from `tasks/result` whether I got the final answer or the server still wants something from me?**

Check `resultType`. In the persistent (Tasks-based) workflow of Model Context Protocol SEP-2322, Multi Round-Trip Requests (Final, created 2026-02-03), a finished task returns `"complete"` together with `isError`, the `content` array and related-task metadata:

```json
{
  "id": 6,
  "jsonrpc": "2.0",
  "result": {
    "resultType": "complete",
    "isError": false,
    "content": [{ "type": "text", "text": "Echo: Hello World!" }],
    "_meta": {
      "io.modelcontextprotocol/related-task": {
        "taskId": "echo_dc792e24-01b5-4c0a-abcb-0559848ca3c5"
      }
    }
  }
}
```

A task that is still waiting on you returns `"resultType": "input_required"` and an `inputRequests` field listing what the server needs. The SEP records the design as accepted, so check the current MCP specification for later changes.